**Starting a run in one call and changing settings for one run only**

Trying a different model, system prompt, tool list, MCP server list or skill set for a single Claude Managed Agents session does not require versioning the agent. The create request can pass the agent in an override form, `{"type":"agent_with_overrides","id":"...","model":{...}}`, which affects only that session. Starting the work in the same request is also possible: as many as 50 events of type `user.message` or `user.define_outcome` can ride along, so the session begins in `running` status without a second call. The field that carries those events is `initial_events`.